**From Validated Finding to Commit-Ready Fix: Remediation in Kai**

Kai is a cybersecurity company whose AI-native platform for autonomous defense uses Claude as its analysis layer. The platform investigates, triages and remediates security findings, and remediation is the stage at which its work reaches engineers directly.

Once Kai has validated a finding as a true exposure, it generates auto-remediation that is as minimally invasive as possible. A fix to one piece of software can disturb the code around it, so Kai resolves dependencies in both directions, upstream and downstream, so that the fix would not introduce a breaking change.

Damiano Bolzoni, Kai's co-founder and CTO, described how this changes the engineer's task. "Engineers do not receive a vulnerability report and a problem to solve," he said. For findings in application security, usually shortened to AppSec, he said that engineers are handed commit-ready fixes, with the dependency analysis already completed. What was left for people, in his words, was "the work that actually requires human judgment."

This remediation sits on top of a design that is meant to keep improving. Anthropic's customer case study on Kai states that the platform's architecture is built so that Kai's capabilities advance as frontier models advance. Within that architecture, a layer of deterministic algorithms called the harness ingests, cleanses, deduplicates, validates and chunks raw security data before it reaches the model, and Kai routes the analysis across Claude Sonnet and Opus models, choosing the one best suited to each task.